**My wrapper passes `--system-prompt` to sessions on Claude Code's self-hosted runner, so it fully overrides the server's prompt, right?**

No, not since version 2.1.283. The Claude Code 2.1.345 changelog records this as a breaking change: text that a wrapper supplies through `--system-prompt` or `--append-system-prompt` is added to the server's prompt. Replacing that prompt takes the flag's `-file` form.

The same changelog lists a second breaking runner change that also dates from 2.1.283. If Anthropic-managed git runs behind a proxy that inspects TLS, set `GIT_SSL_CAINFO` to the proxy's CA file. Setting `GIT_SSL_NO_VERIFY` may no longer be enough.